Hannah is renaming a field across forty files of a mobile app, and she has pressed "yes" so many times that she has stopped reading. She wants Claude Code to change files freely, but she doesn't want it running things in her shell unasked.

The acceptEdits permission mode matches that split. A permission mode sets what Claude Code may do without asking, and Shift+Tab cycles through the modes. In acceptEdits, file edits go through with no prompt. Claude still asks before three kinds of action:

- running shell commands
- making network calls
- touching anything outside the working directory

The rename proceeds without interruption, and a prompt appears when Claude wants to run the test suite. For work where Hannah wants tighter control, she should stay in default mode.